A rate of $10 per million input tokens and $50 per million output tokens applies to two Anthropic models that share one underlying model. At those rates, a token of generated output costs five times as much as a token of input sent to the model. The first of the two is Claude Fable 5, which is open to all customers. The second is Claude Mythos 5, which goes to Project Glasswing participants.